**Reference table: what happens to a request under each Inference hooks setting**

In a Claude Enterprise organization, Inference hooks pass checked items to the organization's AI security server and hold them until it answers allow or deny, ahead of any processing by Claude. The default scope is prompts and tool calls; uploaded files and their Microsoft Purview sensitivity labels (MIP labels) can be checked in beta. Two controls, **Enforce verdicts** and **Mode** (under **Failure handling**), determine the outcome.

| Enforce verdicts | Mode | Server contacted? | On a deny | Server unreachable or verdict times out |
| --- | --- | --- | --- | --- |
| Off | Any | Never | Nothing is inspected | Not applicable |
| On | **Allow the request** | Yes | Blocked | Proceeds uninspected (fail open) |
| On | **Block the request** | Yes | Blocked | Inference stops (fail closed) |
| On | **Shadow mode** | Yes | Not blocked | Not a failure policy |

The name **Allow the request** describes failures only; a deny that arrives still blocks. **Shadow mode** shares the dropdown but serves rollout: the server sees the items and returns verdicts that block nothing.

When no verdict can be delivered for a file, **Block the request** refuses it and **Allow the request** lets it through. Two exceptions apply:

1. Certain failures cause a file to be refused whichever of the two is selected, and this can happen with file checks turned off.
2. When Anthropic can't read whether the organization may use Inference hooks, a file goes ahead unchecked under **Block the request**, and the organization's size limit isn't applied.